Seeing the word "auto" in an agent's settings, the developer of an amateur observatory's scheduling tool assumed that the agent would never stop to ask anything. The plan was to launch it from Ruby at dusk and go to bed.

In Claude Managed Agents (under `client.beta` in the Ruby SDK), the `auto` permission policy does not promise unprompted execution. A tool call can pause for approval, and the event loop that streams the session is what answers it. The loop spots a paused call when an `agent.tool_use` or `agent.mcp_tool_use` event has `evaluated_permission == :ask`, and it replies with a `user.tool_confirmation` event that carries `tool_use_id` and a `result`.

With the developer asleep and nobody watching, that `result` is `"deny"`. Answering `"allow"` to every paused call is never acceptable; an `"allow"` comes from a person's decision or from a rule the developer writes.